**Q: I run Claude Code Desktop in Bypass permissions mode most days. I figured the iOS simulator consent prompt still shows up regardless. Does it?**

A: You can't count on it. In Bypass permissions mode, Claude might control a simulator and take screenshots of it without asking first, and those screenshots are sent to Anthropic under your normal conversation retention settings. To have Claude ask before it uses a simulator you haven't explicitly allowed, switch to a permission mode such as **Manual**.

The iOS Simulator pane is a macOS public beta for Pro, Max, Ultra, Team, and Enterprise plans. Third-party providers and Enterprise organizations with a HIPAA configuration enabled are excluded.